Arjun writes strict parsers: any JSON object with an unlisted `type` value raises an error. He is now modeling flagged Claude API messages for a data pipeline and plans closed lists of types for every nested object.

That design is fragile for Get Review Item, the beta Compliance API endpoint `GET /v1/compliance/review/items/{item_id}`. New types can appear in six places, and code should accept a type that it doesn't know in each:

- `actor`
- `provider`, inside a `federated_actor`
- `details`
- `content`, inside message details
- `content_unavailable_reason`
- `read_reason`

Several of these list a single type, such as `message` for `details`, `create_message` for `content` and `safeguards_review` for `read_reason`, which makes hard-coding tempting. Arjun gives each branch on `type` a default case that keeps the item flowing through the pipeline instead of failing.